A developer-experience specialist spent years fighting to prove small efficiency gains from better tooling. Now her teams report huge jumps with AI agents, and she is unsure what is left to measure.

Boris Cherny, creator of Claude Code at Anthropic, described this change in his Office Hours conversation with Spotify's Niklas Gustavsson. A big developer-productivity win used to be a few percentage points, he said, if a team was lucky enough to measure it. People were now seeing improvements of many dozens or hundreds of percentage points.

Cherny split the question in two: the improvement in productivity, and the cost of getting it. He said people now want to attribute the gain, asking "how many tokens did it take, how many hours did it take? What was the productive output?" For the specialist, that means setting model usage and time spent against what was produced.